**Non-default folders for agents, hooks, themes etc. in a Claude Code plugin: how?**

Give the component keys paths in `.claude-plugin/plugin.json`, the plugin's manifest. For example:

```json
{
  "name": "deploy-tools",
  "skills": ["./extra-skills/"],
  "agents": ["./agents/reviewer.md"],
  "hooks": "./config/extra-hooks.json",
  "lspServers": "./.lsp.json",
  "outputStyles": "./styles/",
  "experimental": {
    "themes": "./themes/",
    "monitors": "./config/monitors.json"
  }
}
```

Note that `themes` and `monitors` are nested under `experimental`. Every path you list has to exist in the plugin directory for validation to pass. If one is missing, or escapes the plugin root, `claude plugin validate` reports `Validation failed`, and Claude Code raises the same problem when loading the plugin.